**Q: `aud`, `oid` and `tid` are all JWT claims, so I put all three under `claims` in my Anthropic federation rule. Right?**

Two of them belong there. In a Workload Identity Federation rule for an Azure managed identity, the audience has its own `audience` field directly under `match`. Only `oid` (the managed identity's object ID) and `tid` (your Microsoft Entra tenant ID) go inside `match.claims`:

```json
"match": {
  "audience": "<APP_ID>",
  "claims": {
    "oid": "9f8e7d6c-1a2b-3c4d-5e6f-...",
    "tid": "<TENANT_ID>"
  }
}
```

For v2.0 tokens, `audience` is the client ID GUID of the app registration that represents the Claude API audience. Decode a real token and copy its `aud` value exactly, because the two must be equal.